A dental practice manager named Priya forwards all supplier mail to one folder. One message from the glove supplier says only that a new invoice is ready and links to the supplier's website. She wonders whether that is enough to get the bill recorded.

It is not. The ap-processor skill in Anthropic's Small Business plugin treats a vendor portal notification email as a link rather than a document, so the email alone is not a bill. The skill tells Claude to ask the owner to download the invoice or forward the PDF.

Other mail is more useful. An accounts-payable (AP) label or folder in Gmail or Microsoft 365, or a `bills@` alias, normally supplies a PDF attachment plus sender context. The skill's intake reference warns about one exception there: some vendors put the invoice in the message body and attach nothing.